An operations manager tracks arrivals, departures and renamed departments in a hand-kept spreadsheet and wants the Claude side of it filled in automatically. The Claude for Government Compliance API reports these changes as audit events. User events include `user.created`, `user.signed_in`, `user.role_changed`, `user.seat_tier_changed`, `user.deactivated`, and `user.reactivated`. Organization events include `org.created`, `org.renamed`, and `org.deactivated`.

To fetch only some types, the manager's script repeats the `activity_types[]` parameter, keeping the brackets because the API ignores the parameter without them:

```http
GET https://<claude-for-government-host>/gateway-api/v1/compliance/activities?activity_types[]=user.created&activity_types[]=user.deactivated
x-api-key: <your-compliance-api-key>
```

These lists are examples of each category, and more types may be added over time.